**Do I have to open a brand-new AWS account to clear "Another organization's External Storage" in EFS Test setup?**

No. For Enterprise Frontier Safeguards (EFS, beta) customer-owned storage on Amazon S3, an AWS account that another Anthropic organization has used can stay. Verify that what you deployed is the file the **Connect storage** dialog provides for this specific bucket, and rerun the test.

A new bucket name is needed if the retest fails, or if no other organization ever used the account. Give the new bucket its own key and roles, and start from **Connect storage**, because **Finish setup** retains the earlier account and bucket name. If the new bucket hits the same failure, tell your Anthropic account team.